Opus 5.6 for Model and Default for Effort were the two values pictured when Anthropic illustrated its new model and effort options. The picture showed the settings of Claude Duet, and it accompanied the December 21, 2026 entry in the Claude changelog titled "You can now choose a model and effort level in Claude Duet."